In the Python SDK for the Claude API, `client.beta.organization.users.list(limit=10)` lists the members of an Anthropic organization through the Admin API, the part of the platform that manages the organization itself. The call returns an iterator that fetches further pages on its own as the loop advances. The `limit` argument sets the page size and does not cap the total, so this loop visits every member:

```python
for user in client.beta.organization.users.list(limit=10):
    print(f"{user.id}: {user.email} ({user.role})")
```